An organization role is something each Claude Enterprise member holds exactly one of. Admin API reads report it as one of five values. `user` is a standard member. `managed` is a member whose permissions are granted through the custom roles attached to their groups. `owner` is an organization owner, and `membership_admin` can manage the organization's members. `primary_owner` is the organization's primary owner, and there is exactly one.